**I think I'm seeing a trend across the papers in my literature review, but I may be cherry-picking. Can Claude check it?**

It can. State the claim and ask Claude to test it against your full set of papers. Claude analyzes whether the trend is real or coincidental and points out exceptions or papers that contradict it. A prompt along these lines works, with X and Y replaced by your own terms:

"I want to say most recent studies focus on X while older ones focused on Y. Does this hold across these papers, or are there contradictions? Help me understand why or why not, and flag any papers that contradict this pattern."